**Accepted file types for skill upload**

Skill upload in claude.ai and the Claude desktop app accepts three kinds of file for a custom skill: a ZIP file, a `.skill` file, or a single `.md` file. The `.md` option has a condition, which is that the file's frontmatter (the YAML block at the top) must have the `name` and `description` fields:

```markdown
---
name: brand-guidelines
description: Apply Acme Corp brand guidelines to presentations and documents, including official colors, fonts, and logo usage.
---
```